`bitmovin-observability-root-cause-analysis`, part of the Bitmovin plugin for Claude, performs root-cause analysis for a video QoE (quality of experience) metric that moved. The metrics its listing names are startup time, rebuffer ratio, error rate, bitrate and video-start-failures. To carry out the analysis, the skill uses the Bitmovin Observability MCP.